**Signeasy plugin: document and template tools**

The Signeasy plugin in the Claude marketplace includes four document tools and two template tools. The document tools are:

```
signeasy_list_documents
signeasy_list_document_sources
signeasy_get_document_signers
signeasy_get_document_download_url
```

The template tools are:

```
signeasy_list_templates
signeasy_get_template_details
```

Together these six account for a quarter of the 24 tools on the listing for Signeasy, a plugin that tracks contract status, activity and signers.